Arjun, a freelance translator, asked Claude for a copy of his chat history from Settings > Privacy. Nothing downloaded in his browser, and his work inbox stayed empty, so he assumed the request had failed. A Claude data export does not download on the spot when "Export data" is clicked. The export is processed first, there may be a small delay while it is generated, and then a download link arrives by email.

The message goes to the address associated with the Claude account. Arjun signed up with his personal address, so that is the inbox to check. The link also requires a sign-in: he must be signed in to the Claude account that the export belongs to in order to download the data. The link expires 24 hours after it is created.